**Q: Our cloud admin won't approve anything without exact ARNs. I need Claude Platform on AWS access for a new service. What do I hand her?**

Give her the IAM actions reference for Claude Platform on AWS: `https://platform.claude.com/docs/en/api/claude-platform-on-aws-iam-actions.md`. It lists the IAM action names, the resource ARNs (Amazon Resource Names) and example policies. The requirements are given per API capability, and the IAM policy has to grant the actions that each capability requires. So write down every Claude API capability that your service will call, look up the actions and ARNs for each one, and send her that list along with the closest policy example. This reference is separate from the page that covers the `AnthropicAWS` client itself.